**Q: So the gap report says our policy falls short. My understanding is that the suggested fix is only a proposal and our actual policy files stay untouched. Have I got that right?**

Yes. In the regulatory-legal plugin of Anthropic's claude-for-legal repository, the gap-surfacer status report names `/regulatory-legal:policy-redraft` as the next step for each open gap. That command produces a marked-up policy redraft carrying `[verify]` tags, together with a change summary. The report's wording on its status is plain: "It's a proposal for the policy owner's review — not a direct edit to source documents." The person who owns the policy reviews the redraft, and running the command does not directly edit the source documents.